A consultancy keeps a deployment tool that confirms which Anthropic organization its credential belongs to before it changes anything. The check was first written in Python, and a developer rewriting the tool in Go goes looking for a method with the same name as the Python one.

The two SDKs spell this call differently. Organization info is part of Claude Platform's Admin API and maps to `GET /v1/organizations/me`. Python calls the method `retrieve`:

```python
org = client.beta.organization.retrieve()
```

Go calls it `Get` and takes a context:

```go
client.Beta.Organization.Get(ctx)
```

Both fetch the same organization info, so the rewritten tool can run its check as before once the name is changed. The Admin API accessors ship in SDK releases from August 26, 2026 on.